**Q: We're rolling out AI coding tools and I'd love to hear where another company hit trouble. What got in DoorDash's way?**

User-facing features were the particular challenge, co-founder Andy Fang told Anthropic's Boris Cherny. A platform change or a code migration is a coding job, but a user-facing feature needs cross-functional buy-in: the designs have to be aligned, and the team has to be sure from a product perspective that it is solving the right problems. DoorDash had processes for this, such as product review, ship review and design review. Fang said they were put in place for good reason and had historically been very important for alignment, but that given how fast things were moving they had become "a huge friction point."